**I believe clearing every panelist from a Zoom webinar goes under the singular `webinar:delete:panelist` scope, even though it removes all of them. Do I have that right?**

You do. The Zoom plugin's granular scopes reference, in Anthropic's knowledge-work-plugins repository, lists the "Remove all panelists" endpoint under that singular scope, together with its two suffixed variants:

```
webinar:delete:panelist
webinar:delete:panelist:admin
webinar:delete:panelist:master
```

The same table lists those three scopes for the "Remove a panelist" endpoint too, so removing one panelist and removing all of them share the `webinar:delete:panelist` name.